"My books are in Xero, but my brother's shop only takes payments through Square," says a sign maker. "Where would a quote for either of us come from?"

Anthropic's small-business plugin includes a proposal-builder skill whose pricing method lists where Claude should look for comparable past jobs. The first is a connected ledger's invoices with line detail, from MYOB, NetSuite, QuickBooks, Xero or Zoho Books. These show what was actually billed, which is what makes them comparable. Past proposals in Drive or M365, an uploaded price list or rate card, and anything the owner pastes in also count.

When no ledger is connected, the method uses a payments connector's charge history by customer, from PayPal, Square or Stripe. That history gives totals only, so for the brother's shop the line arithmetic has to come from him.